**When a merged skill change shows up in Claude Tag channels**

After someone merges an improvement to a Claude Tag skill, the place to see it is a new thread: the next thread started in any covered channel works from the revised instructions. No upload is needed in between. The merge pushes the change to the skills repository's default branch, and that push causes the plugin containing the skill to be refreshed for the organization through the automatic marketplace sync.